**Compliance review and Google-managed data controls in Java**

Working with compliance review cases, notices and items from the Anthropic Java SDK requires the release of 2026-11-24 or a later one. So does using Google-managed data controls, which that release added for both user profiles and Google Cloud projects, or using the shorthand for the service account target of a federation rule. The release that introduced all of these was version 3.14.0.